**`/model`, `/effort` and `/rename` from `claude agents`**

`/model`, `/effort` and `/rename`, when sent from `claude agents` to a busy background session, changed their timing in Claude Code 2.1.290 (October 5, 2026). They started to apply right away and without a confirmation. Before this version, the same three commands took effect only when the session's turn ended.